**Briefing for the lawyer who verifies a tabular review**

*Subject.* The table produced by `tabular-review`, a skill in the `corporate-legal` plugin of Anthropic's `anthropics/claude-for-legal` repository, has a row for each document and a column for each data point.

*Status of the contents.* The skill states that it is no replacement for a human reading the document. Everything in a cell is a lead awaiting verification rather than a finding. The output is built so that checking goes quickly, not so that it can be skipped.

*How the cells are filled.* Once a sample run has tested the schema, the skill has Claude assign one sub-agent to each document, working in parallel. A cell carries a value, a state, a verbatim quote and a location. A normalization pass afterwards flags outliers and inconsistencies.

*Where the evidence is.* The skill's "verbatim rule" requires any column whose type is not `verbatim` to capture the exact supporting quote as a companion field. A `classify` cell, which holds one value from a fixed list, might read "consent not unreasonably withheld". The skill calls such a cell useless without the sentence it came from, because the reviewer's job is to check whether that is the right read. The answer is interpretation and the quote is evidence.

*How much work to expect.* The run ends with a summary of the verification workload, counted per column across three states. A `not_present` cell means the document was read and the clause is absent, `unclear` means something is there that cannot be confidently classified, and `needs_review` means a human must decide. The summary also names the flagged columns, gives the file locations and repeats the lead-not-finding reminder.